**Pointing a Bundle at the right Slack channel**

When a Bundle is attached to a Slack channel with the Anthropic Terraform provider, the channel is named by an identifier with the prefix `slch_`. Slack's own `channel_id` is the wrong value here, because the provider expects the `id` of the channel object. Switching to a different channel afterwards destroys the attachment resource and re-creates it, since the setting cannot be updated in place. This setting is the optional String argument `slack_channel_id` on the `anthropic_beta_claude_tag_bundle_target` resource.

```terraform
type             = "slack_channel"
slack_channel_id = "slch_01SvpyRQK3nN6eH9uhRA7n1q"
```